**Questions and answers on monitoring and consistency across sites**

These answers reflect Sections 10.1.7 and 10.1.8 of the NIH/FDA Phase 2 and 3 protocol template in the clinical-trial-protocol skill, part of Anthropic's healthcare GitHub repository.

**What belongs in a clinical monitoring plan (CMP)?**
A separate CMP should detail who monitors, at what frequency, at what level of detail, and how reports are distributed. A trial without one puts all of those details in Section 10.1.7 of the protocol.

**What determines how much monitoring a trial receives?**
Type, frequency and extent depend on factors considered in the risk assessment. They include study design complexity, endpoint types, the population's clinical complexity, geography, the relative experience of the Principal Investigator (PI) and of the sponsor with the PI, electronic data capture, the intervention's relative safety, study stage and quantity of data.

**How is consistent monitoring checked?**
Section 10.1.7 has one example text for trials with a CMP and another for trials without. Each states whether independent audits will be conducted to ensure consistent monitoring across all participating sites. The CMP version adds that monitors are following the CMP.

**How is agreement among examiners maintained?**
Site quality management Standard Operating Procedures (SOPs) should describe, if applicable, calibration exercises before and during the study that train examiners and maintain acceptable intra- and inter-examiner agreement. They should also cover staff training methods and their tracking.

**What do monitors verify, and who gets access?**
In the Section 10.1.8 example text, monitors follow written SOPs to verify compliance with the protocol, International Conference on Harmonisation Good Clinical Practice (ICH GCP) and applicable requirements such as Good Laboratory Practices and Good Manufacturing Practices. The investigational site opens trial-related sites, source data/documents and reports to sponsor monitoring and auditing and to inspection by local and regulatory authorities.